A code reviewer sees a colleague's patch for an agent that stops right after a restart. The patch overwrites the leftover "stop" marker with a "keep going" value before launch. He recalls that someone tried this already and wants to know what its limit was.

This was the first attempted fix in the Long-Horizon Coding Agent Demo (anthropics/riv2025-long-horizon-coding-agent-demo, archived). A completed session leaves `desired_state: "pause"` in `agent_state.json` on EFS, storage that survives container restarts, and the next session reads it. The attempt called this before starting the subprocess:

```python
_set_agent_desired_state("continuous")
```

LEARNINGS.md notes that the function only updates the file if it already exists. It is a no-op when the file is absent, such as on fresh EFS or the first ever run. The fix finally applied in `bedrock_entrypoint.py` deletes the stale file instead of updating it.